# Questions and Answers: Interactive and Media Components in Zoom Team Chat Cards

**Where are these components documented?**
They appear in the Message Card Components Reference, a file in the team-chat skill of the partner-built Zoom plugin. The plugin lives in knowledge-work-plugins, one of Anthropic's GitHub repositories. The file serves developers who build rich interactive messages for Zoom Team Chat chatbots.

**How does a card show buttons?**
A component of type `actions` renders clickable buttons, and those buttons trigger webhooks. Every button is an entry in the `items` array with three properties: `text` for the label, `value` and `style`.

```javascript
{
  "type": "actions",
  "items": [
    { "text": "Approve", "value": "approve", "style": "Primary" }
  ]
}
```

**Does a dropdown also use `items`?**
No. The `dropdown` component, a select menu, keeps its options in an array called `select_items`. An option looks like `{ "text": "Option 1", "value": "opt1" }`.

**Is there a way to offer free-text input?**
The `form_field` component is a text input field. The reference writes it as `{ "type": "form_field", "editable": true, "text": "Enter your name" }`.

**How is an image added, and must it link somewhere?**
Images use the `attachments` component, and the link is optional. `img_url` points to the image, while `resource_url` names the link's destination.

**Are an attachment's title and description plain strings?**
They are objects nested under `information`, and the words go in each object's `text` field.

```javascript
"information": {
  "title": { "text": "Image Title" },
  "description": { "text": "Click to view" }
}
```